`disableWindowsBashCommandSplit` is a managed setting for Claude Code on Windows, added in the 2.1.335 release (December 3, 2026). On Pro and Max plans, setting it to `true` keeps Bash commands in one argument, for tools that match command lines. The drawback is that long commands may fail. The setting applies to v2.1.319 or later.